**My validation flags `anthropic_actor` rows from the Compliance API as corrupt because `email_address` is null. Should I open a bug?**

There's no bug; relax the validation. In the Activity Feed, an `actor.type` of `anthropic_actor` means that Anthropic acted on your organization, for example through internal tooling. Its `email_address` is always `null`, because Anthropic operators are not represented by individual email. The field is present only for shape consistency with `user_actor`, the type for signed-in claude.ai or Claude Console users. The actor object looks like this:

```json
{
  "type": "anthropic_actor",
  "email_address": null
}
```

Allow `null` for this actor type, and don't expect the value to be filled in on any entry.